A logistics company runs a route-planning agent on its own Kubernetes cluster with self-hosted Claude Managed Agents. The agent's commands work on local files only, so the engineer wants to cut the sandbox pods off from the network, but the pods must still find the server.

The setting is `egress.mode: closed` in `cma-values.yaml`. A sandbox, the pod where the agent's shell and file tools run, has no DNS in this mode and needs the server's IP address. Once the server is installed, print it:

```bash
kubectl -n cma-server get svc cma-server -o jsonpath='{.spec.clusterIP}'
```

The result becomes the `address` of the entry under `egress.closed.hosts`. One variation applies when the server values file has `earlierNames: true`. The Service is then called `cma-onprem`, and that name belongs both in the command and in the entry's `name` value.